Three independent on/off options can turn one system prompt into as many as eight variants. For Claude API prompt caching each variant is a separate prefix, because an entry is reused only when the rendered bytes up to the `cache_control` breakpoint match exactly. Requests with different option settings therefore can't reuse each other's entries. The construct behind this fragmentation is the conditional system section, written in Python as `if flag: system += ...`.